The runbook at a podcast network says to swap credentials in one step: paste in the new value and delete the old one. Its developer wonders whether that works for the secret that authenticates Anthropic's calls to the network's Claude prompt screener.

It would reject some legitimate traffic. When the signing secret for Inference hooks (Claude Enterprise only) is rotated, the cutover is immediate. Even so, requests signed with the previous secret can keep arriving for about a minute, plus any that were already in flight. The AI security server should accept signatures from both secrets during the switchover. In Python, where `verify(secret, headers, body)` is the server's own signature check returning `True` or `False`:

```python
accepted = any(
    verify(secret, headers, body) for secret in (new_secret, old_secret)
)
```